# Test plan for a Java coding agent moving from Claude Opus 4.1

This plan covers a Java SDK agent that edits files, returns structured outputs (responses that follow a schema), and reaches Model Context Protocol servers through the MCP connector. Run it against Claude Opus 5.6 in a development environment before switching production traffic.

**Test 1: request contents.** Capture an outgoing Messages API request. It should contain no prefilled assistant turn, sampling parameters, `disabled` thinking type, thinking budget, or forced tool use. An effort level replaces the budget, and `auto` replaces forced tool use. If the agent uses computer use, confirm that it has moved to the toolset with an updated agent loop. These checks suit Claude Opus 4.5 code as well.

**Test 2: output format.** Confirm that `output_format` has given way to `output_config.format`, which Java writes as `outputConfig.format`. Claude Opus 4.5 code makes this change too.

**Test 3: schemas.** Scan output schemas and strict tools for nonstandard keywords such as `nullable`, and remove them. Then verify that the agent copes with output that fails its schema.

**Test 4: MCP.** Check that MCP tool lists are pinned, which is a beta feature, and rename any MCP server that the API rejects. Tests 3 and 4 apply from Claude Opus 5.5, 5, 4.8, 4.7, 4.6, 4.5, 4.1, Claude Sonnet 5.5, and Claude Sonnet 5.

**Test 5: steps only for Claude Opus 4.1.** Confirm that the code handles the `model_context_window_exceeded` stop reason. Update the text editor tool if the agent uses an earlier version.

**Test 6: rollout.** Verify that edits to `tools` or `system` take effect in new conversations. Applying them to a running conversation might require dropping the failing blocks.